**A team lead's short list for using Claude Code in PyCharm**

Grace leads a machine-learning team that is adopting Claude Code inside PyCharm. Someone asks which permission mode to pick and proposes one that edits files without interrupting.

She suggests considering Manual mode for edits when Claude Code runs in a JetBrains IDE. Both `acceptEdits` and auto mode approve most edits inside the working directory without asking, except in protected paths. That matters here because, in `acceptEdits` mode, Claude Code may be able to modify IDE configuration files that the IDE can execute automatically, which may bypass the permission prompts for Bash execution.

Her note to the team has three lines:

- Consider Manual mode for edits.
- Take extra care that Claude is used only with trusted prompts.
- Know which files Claude Code has access to modify.